A developer testing another skill set, or a shorter MCP server list, doesn't have to touch an agent that other sessions rely on. The Claude Managed Agents beta allows a different `skills`, `mcp_servers`, `tools`, `system` or `model` value for a single session through an override. If the model is what changes, nothing from the agent's `model` object is merged in: its `effort` setting is not inherited. Placing `effort` inside the override's own `model` object is how that session runs at a chosen level.